**Forum thread: "Can I make each poll wait five seconds?"**

*Topic: Claude Managed Agents (beta, header `managed-agents-2026-04-01`), self-hosted environments, Python SDK.*

**Original post.** I use `work.poller()` to claim sessions from my environment's work queue, and the queue is often quiet. I planned to set `block_ms` to 5000 so that the process keeps waiting instead of giving up. Is that the right knob?

**First reply.** That value is out of range. `block_ms` is how long one poll waits for work to arrive, in milliseconds, and it has to be between 1 and 999. Leave it unset and you already get the longest wait, a 999ms long-poll. You don't need more, because the helper starts another poll automatically. If you ever want the opposite, a check that doesn't block, pass `None`.

**Second reply.** The behavior you describe belongs to a different option. `drain` decides what happens at an empty queue: either the poller stops polling, or it goes on waiting for new work. A long-lived process like yours wants the waiting behavior, so don't turn `drain` on.

**Original poster.** A teammate writes our other services in TypeScript and Go. Are the names the same?

**First reply.** The four options are the same, but the spelling changes:

| Python `work.poller()` | TypeScript `new WorkPoller()` | Go `environments.NewWorkPoller()` |
| --- | --- | --- |
| `drain` | `drain` | `Drain` |
| `block_ms` | `blockMs` | `BlockMs` |
| `reclaim_older_than_ms` | `reclaimOlderThanMs` | `ReclaimOlderThanMs` |
| `auto_stop` | `autoStop` | `AutoStop` |

The non-blocking value differs as well. TypeScript uses `null` and Go uses `param.Null[int64]()`.